For Claude to repair a broken query, the error has to be captured as text that can go into the next prompt. The Claude Cookbook's Text to SQL guide (September 23, 2024) achieves this in Python by placing its `run_sql(sql)` call inside `try`/`except Exception as e`. A working query produces `True, result, "Query executed successfully."`, while a failing one produces `False, None, str(e)`. The wrapper is named `execute_sql_with_feedback`, and the guide's retry loop unpacks it like this:

```python
success, result, feedback = execute_sql_with_feedback(sql)
```